# Briefing: shared and look-alike scopes in Zoom's user APIs

**Subject.** The partner-built Zoom plugin in the anthropics/knowledge-work-plugins repository carries a granular OAuth scopes reference, `skills/oauth/references/granular-scopes.md`, which lists the scope strings for each Zoom API endpoint. Some scopes cover more than one endpoint, and some similar names belong to different endpoints.

**Scheduler as a product and schedulers of a user.** Zoom Scheduler is a product with its own `scheduler:` prefix, and its "Get user" endpoint lists `scheduler:read:user` and `scheduler:read:user:admin`. A user's schedulers fall under the Zoom User product instead. They are listed with `user:read:list_schedulers` and deleted with `user:delete:scheduler`.

**One delete scope for two endpoints.** Both "Delete a scheduler" and "Delete user schedulers" use `user:delete:scheduler`. Assistants work the same way, since "Delete a user assistant" and "Delete user assistants" both use `user:delete:assistant`. Adding assistants uses `user:write:assistant` and listing them uses `user:read:list_assistants`. The reference gives all the assistant and user scheduler scopes in unsuffixed, `:admin` and `:master` variants.

**A borrowed settings scope.** User settings are read with `user:read:settings` and changed with `user:update:settings`, each in all three variants. "Get meeting summary templates" reuses `user:read:settings` and `user:read:settings:admin` and has no dedicated scope.

**ZAK and token endpoints.** "Get the user's ZAK" has its own scope, `user:read:zak` or `user:read:zak:admin`, and no `:master` form is listed. "Get a user's token" is a separate endpoint under `user:read:token`, and "Revoke a user's SSO token" uses `user:delete:token`. Those two token scopes appear unsuffixed, with `:admin` and with `:master`.